**New tests that look like the old ones**

Teams usually want added tests to use the same framework, style and assertion patterns as the rest of the suite. That consistency comes from studying the project's current test files, which Claude Code does when it writes tests. Those files show how the team writes tests, while the request should say exactly which behavior to check. Both points are part of test generation in Claude Code.